An essay-feedback tool for students is graded on two metrics, and its eval runner writes a bare `true` or `false` for each case. When the developer opens the report, both metric columns hold dashes.

In the Eval table of the claude-api skill's full eval report viewer, built by `build-report.mjs`, every declared metric column should show a number. Dashes mean the runner's `grade` output isn't in the `{metric_id: number}` dict form, which maps each metric's id to a numeric value. With this developer's two metric ids, a `grade` value in the right form looks like this:

```json
{"specificity": 1, "tone": 0.5}
```

She changes the runner to emit that form and rebuilds `report.html`. To verify, she clicks into one passing case and one failing case, because the numbers should appear in both.